Letting a colleague handle billing in a Claude Enterprise organization doesn't require promoting them to Owner. A custom role can open individual administrative areas, with billing, identity, and privacy as examples, through what are called admin permissions. When the person should hold every admin permission that an Owner has rather than selected areas, the custom role can grant the permission named Owner access. As with any custom role, the member's role must be "Custom" for this to apply.